**Imports for the Go tool runner**

`github.com/anthropics/anthropic-sdk-go/v2` and `github.com/anthropics/anthropic-sdk-go/v2/toolrunner` are the two Anthropic Go SDK imports needed for the beta tool runner, which automates Claude's tool use loop. The first provides the `anthropic` package, home of types such as `anthropic.BetaTool` and `anthropic.BetaToolRunnerParams`. The second provides the `toolrunner` package, which contains `toolrunner.NewBetaToolFromJSONSchema` for creating tools.

```go
import (
    "github.com/anthropics/anthropic-sdk-go/v2"
    "github.com/anthropics/anthropic-sdk-go/v2/toolrunner"
)
```